While inspecting her Terraform state, Amara, a platform engineer at a travel booking site, notices that the field for her agent's inference region is empty. She wants to know which region requests use in that case.

The field is `model.inference_geo` in `anthropic_beta_bedrock_agent`, the resource in the Anthropic Terraform provider that defines a Managed Agents agent on Amazon Bedrock. It is a string giving the geographic region for model inference, and it is read-only, so Amara cannot assign it in her configuration. When it is unset, requests fall through to the workspace's `default_inference_geo`, which is the value she should look up. Separately, the inference profile ID in `model.id` carries a prefix such as `us.`, `eu.` or `global.`, and that prefix decides where the model runs.